**Q: Our automation resends a service account's full desired state to the Claude API, including `"organization_role": "admin"`. The account is already admin, so that counts as a no-op with no extra credential needs, doesn't it?**

Don't assume so. On the Claude API's Update Service Account endpoint (`POST /v1/organizations/service_accounts/{service_account_id}`), setting `organization_role` to `admin` may require an interactive credential, and that holds even when the role is already `admin`. An interactive credential means a user OAuth token or a Console session. If the automation has no intention of changing the role, leave `organization_role` out of the body or send `null`; either one keeps the current role. The endpoint's baseline requirement is an OAuth access token with the `org:admin` scope.